**Code execution sandbox inventory: analysis, charts, utilities, shell**

The sandbox of the Claude API code execution tool pre-installs these groups:

* **Data science:** pandas, numpy, scipy, scikit-learn, statsmodels
* **Visualization:** matplotlib, seaborn
* **Math and computing:** sympy, mpmath
* **Utilities:** tqdm, python-dateutil, pytz, joblib

Command-line tools such as sqlite, rg (ripgrep), fd, bc, unzip, unrar and 7zip are present too. Packages outside the pre-installed set can't be added at runtime, since the container has no internet access.